Task 1 Verification is the first block of the input checklist in Task 5 (Report Assembly) of Anthropic's initiating-coverage skill. It confirms that the company research document exists at 6,000-8,000 words. It then checks that management bios are complete at 300-400 words each for 3-4 executives, that the competitive analysis covers 5-10 competitors, and that the risk assessment covers 8-12 risks.